The log of message IDs that a platform keeps is its tool for tying Enterprise Frontier Safeguards (EFS) data to individual customers. It serves two lookups. For a message listed in a Safety Case, the platform searches the log for that message's ID to learn whose message it is. For an Access Transparency record that has no `user_profile_id`, the platform takes the message ID in `resource_details.id` and matches it against the same log.